A nightly Ruby job summarizes the day's conversations from a pet-adoption chat by replaying stored messages to Claude. The job builds its own plain client, and the developer wonders whether transcripts in which a backup model took over can be replayed untouched.

Those transcripts contain `fallback` blocks. The chat app uses the Ruby SDK's client-side fallback middleware (beta), `Anthropic::BetaRefusalFallbackMiddleware`, which marks each handover after a refusal with such a block and removes the blocks from history before sending. The nightly job's client has no middleware, so it sends the `fallback` blocks as they are. The Claude API then needs a `server-side-fallback` beta on the request.

The job has two routes: send that beta, or register the middleware on its own client. For the second, the call must be Create a Message through the beta namespace, and the fallback list can't be empty, because an empty list turns the middleware off.